To learn that a server's list of tools, prompts or resources has changed, a Model Context Protocol (MCP) client on version 2026-07-28 asks for the matching notification when it calls `subscriptions/listen`. Receiving `notifications/resources/list_changed` takes `resourcesListChanged` set to true. For `notifications/prompts/list_changed` the flag is `promptsListChanged`, and for `notifications/tools/list_changed` it is `toolsListChanged`. All three flags belong to the `SubscriptionFilter` object, which the request carries in its `notifications` parameter.